**Official sample code for Zoom Video SDK on the web: where?**

On GitHub, under github.com/zoom. The video-sdk/web skill in the partner-built Zoom plugin (anthropics/knowledge-work-plugins) lists six official sample repositories for the Zoom Video SDK for Web:

| Type | Repository |
|---|---|
| Web Sample | `videosdk-web-sample` |
| React SDK | `videosdk-react` |
| Next.js | `videosdk-nextjs-quickstart` |
| Vue/Nuxt | `videosdk-vue-nuxt-quickstart` |
| Auth Endpoint | `videosdk-auth-endpoint-sample` |
| UI Toolkit | `videosdk-zoom-ui-toolkit-react-sample` |

Each URL adds the repository name to the same base, as in https://github.com/zoom/videosdk-web-sample. That web sample is also the one the skill names as its main sample repository.